`AWS_REGION` and `ANTHROPIC_AWS_WORKSPACE_ID` point the Anthropic CLI (`ant`) at Claude Platform on AWS; the flags `--aws-region` and `--aws-workspace-id` are the alternative. Support requires `ant` 1.42.0 or later, and `ant apply` needs a newer release. All commands, including `ant apply`, then reach the AWS gateway with SigV4 signatures, using the credentials that the AWS default credential chain finds: `AWS_PROFILE`, SSO, environment keys or a role.

```sh
export AWS_REGION="your-region"
export ANTHROPIC_AWS_WORKSPACE_ID="your-workspace-id"
ant models list
```